A translational researcher studying one gene normally visits three websites: one for its variants, one for drug interactions, and one for expression by cell type. Her computational colleague, meanwhile, distrusts any lookup whose logic he cannot read.

The database skills in Anthropic's Claude Science, a library of pre-built Python skills, answer both of them. Because the skills run code rather than retrieve documents, Claude can chain them inside a single analysis. It can pull a gene's variants from one database, cross-reference drug interactions in another, and check expression across cell types in a third. For the colleague, each skill is open source. Computational teams can inspect the query logic, pin versions, or extend a skill with their organization's own filters and output formats.